**Q: My company requires trusted devices for Claude Code Remote Control. My teammates get sign-in prompts, but in Chrome I never saw one. Is the check broken for me?**

Probably not. Trusted Devices, the setting that requires a verified device before you can view or steer Remote Control sessions, can accept what is called a device-bound sign-in. Some browsers, Chrome among them, can tie your claude.ai sign-in to a key stored on the computer, using Device Bound Session Credentials (DBSC). If claude.ai accepts that key for Trusted Devices, you might not be prompted to sign in or enroll for as long as the browser keeps proving that it has the key. Skipping the prompt isn't guaranteed: it depends on the browser supporting DBSC and on claude.ai accepting the key.